`:rate_limit_error` and `:overloaded_error` are two of the Symbols returned by `.type` on `Anthropic::Errors::APIStatusError` in the Anthropic Ruby SDK. The field exists for programmatic error classification: one `rescue` clause can handle a rate limit differently from an overload. Other types exist as well, so branching code should include a default case.

```ruby
begin
  client.messages.create(model: :"claude-opus-5-6", max_tokens: 16000, messages: messages)
rescue Anthropic::Errors::APIStatusError => e
  case e.type
  when :rate_limit_error then puts "Rate limited"
  when :overloaded_error then puts "Overloaded"
  else raise
  end
end
```